A developer has written pages of directions telling her assistant how to carry out a recurring task, and she wishes she could hand it a working program together with the explanation. Agent Skills gave Rocket Money that ability. They let the team package executable scripts alongside instructions, where before they would have had only prose. Seeing Agent Skills was the point at which the self-healing pattern behind Rowan, Rocket Money's Claude-based financial agent, crystallized for the team. In that pattern, a routine task such as a cancellation runs as code until it breaks, usually because a website changed, and an agent then finds the break, repairs the process and turns it back into code.